`device-code` is the default value of `inferenceFoundryAuthFlow`, the Claude Desktop on 3P key (since 1.19367.0) that selects how Entra ID sign-in works for the Foundry provider. In this flow the app displays a code, and the user enters it at microsoft.com/devicelogin. The flow has one prerequisite in the Entra ID app registration: the "Allow public client flows" setting must be enabled.